The Consumer Key, the Consumer Secret and the My Domain host are the three values to collect from Salesforce when setting up Claude Tag's Salesforce connector. The Consumer Key is the client ID of the connected app (or External Client App) and appears on the app's **Settings** tab. The Consumer Secret is the same app's client secret. The My Domain host is the Salesforce org's own hostname, for example `yourcompany.my.salesforce.com`.